**Q: I found a Claude Security "asset updated" event in the compliance feed. How do I tell which setting actually changed?**

Check `updated_fields`. On a `claude_security_scan_project_asset_updated` activity from the Claude Compliance API (GET `/v1/compliance/activities`), this optional array of strings names the repository scan settings whose value changed. Examples include "branch", "base_paths" (the directories that get scanned) and "exclude_paths" (the directories that are left out).

```json
{
  "type": "claude_security_scan_project_asset_updated",
  "updated_fields": ["branch", "exclude_paths"]
}
```

That excerpt shows a change to the branch and to the excluded directories. Write your parser defensively: the field is optional, so it may be missing, and when it is present the list can be empty.